A backend developer has a simple research bot working and is now asked for an assistant that remembers company context, runs scripts, checks in before acting and splits up work. He doesn't know which building blocks exist. The Claude Cookbook's chief of staff notebook, published September 12, 2025, assembles such a multi-agent system in Python with the `claude_agent_sdk` package, which it calls the "Claude Code SDK". It introduces seven features step by step:

- Script execution with the Bash tool.
- Persistent memory with a `CLAUDE.md` file in the working directory.
- Custom output styles for different audiences.
- Plan mode, which produces a plan for approval before any action.
- Slash commands, shortcuts that expand to full prompts.
- Hooks, used for guardrails and audit logging.
- Subagents, specialists with their own instructions, tools and context.

The SDK gives programmatic, headless access to Claude Code's capabilities, and the notebook sets its model to `claude-opus-5-5`.